Engineers at a solar installation company keep reminding Claude in Slack to check the wiring guide first, typing the same sentence at the top of each request. The reminder belongs in the Bundle, the named set of access and optional instructions that supplies their tools. The Claude Tag API (beta, Claude Enterprise organizations only) replaces a Bundle's instructions through an update call. In the Python SDK, with an Enterprise Admin API key that has the `write:claude_tag` scope:

```python
client = anthropic.Anthropic()

bundle = client.beta.organization.claude_tag.bundles.update(
    "capp_011CZkZjLP1cWxj5EtMmdgbq",
    instructions="Check the wiring guide before you answer.",
)

print(bundle.instructions)
```

The text sent replaces the previous instructions and must follow the rules for Bundle instructions. The returned object carries the text in `bundle.instructions`. A session that is already running doesn't receive the new wording, since it goes only to sessions that start after the update.